A plant controller reads instructions for a factory assistant that keep referring to "the ERP" without saying which one, and she wonders whether they apply to her business system. The assistant is the Claude for Manufacturing plugin, kept in the anthropics/claude-plugins-official GitHub repository. Its shared file `shared/erp-connectors.md` settles the term for every skill: "the ERP" means whichever of Oracle NetSuite or Infor M3 is live for the plant. A plant runs one of the two. To find out which one her plant's skills will use, she looks at the plant's profile, whose `### Systems` line names it. The profile's layout is referenced at `skills/onboarding/reference/config-profile.md` in the plugin.